Nobody at a real-estate agency can tell why some generated listings exceed the length limit or leave out parking. The single prompt ends with "check your work", and only the final text comes back.

The self-correction chain exposes what happens in between. Prompt chaining splits a task into sequential Claude API calls, and self-correction is its most common pattern. It has three steps:

1. Claude generates a draft listing.
2. Claude reviews that draft against criteria, here the length limit and the required details.
3. Claude refines the draft based on the review.

Because every step is a separate API call, the agency's code can log, evaluate or branch at any point. It can store each review to learn which criterion fails most, score drafts against final versions, or skip the third call when the review finds nothing to fix.